**Keeping a user's competitor figures intact**

Numbers that a user supplies in a spreadsheet should reach the slides unchanged, with no recalculation and no fresh rounding. They also need to land under the right metric, so the mapping of columns to metrics is confirmed first and the figures are extracted only afterwards. Both instructions apply when the user has uploaded competitor data as an Excel or CSV file. They are given to Claude during the scoping phase of `competitive-analysis`, the skill for competitive landscape decks in the anthropics/financial-services repository.